If a credential's `allowed_hosts` and `path_prefixes` both match those of another credential in the same Bundle, the Claude API beta responds with status 409. The existing credential can be identified from the `credential_id` string in the details, an identifier beginning with `apc_`. This error has the code `credential_already_exists`, and its details type is `BetaCredentialAlreadyExistsErrorDetails`.